Teachers and students need different things from the same math task: the teacher needs to know where the difficulty lies and what to watch for, and the student needs the problem. Anthropic's `k12-lesson-differentiation` skill stores both together, as a `teacher` facet written as a plain sentence and a `student` facet containing the problem. One such task occupies each key from `shared.t1` up to `tN` in `differentiation.json`, and together these keys form the core problem set used by the Below, At and Above tiers.